`claude-plugins-official`, Anthropic's official plugin marketplace for Claude Code, has auto-update on by default, so plugins installed from it update automatically. The same default applies to the other official marketplace names, with two exceptions: `knowledge-work-plugins` and `first-party-plugins`. Marketplaces added from claude.ai also start with auto-update turned on.